Testing a retrieval augmented generation (RAG) pipeline for Claude calls for questions whose expected results are known in advance. The Claude Cookbook RAG guide from July 2, 2024 uses 100 synthetically generated samples for this. Alongside each question it records the relevant chunks of Claude documentation, which retrieval should surface when the question is asked, and the right answer. These samples can be inspected by opening `evaluation/docs_evaluation_dataset.json`.